An exchange student from Canada has just started learning Korean and wonders whether she can explore Korean music charts through Claude in English. For the Melon plugin in the Claude marketplace, the answer is not yet. Its listing states: "The service is currently available in Korean only." The listing goes on to say that an English version is scheduled to be made available "within this year, with an anticipated release in October." That October date is an expectation given by the listing, not a release that has been confirmed as done. For now, if she adds Melon to Claude to browse charts, get personalized recommendations or play songs in the Melon app, she should expect a Korean-language service, with English planned for later.